"HTTP error (status 408, 429, or 5xx)" and "Timeout" are two errors that a Claude API OpenTelemetry destination, the OTLP endpoint receiving spans, can report. The first likely means the endpoint was overloaded, limited the rate of requests, or had an error. The second likely means no response came in time: the endpoint gets 5 seconds for the TLS handshake and 5 seconds to send response headers, and each delivery times out after 10 seconds in total. The API retries both kinds later, a limited number of times.